**Memory version ownership and retention**

Memory versions, the per-change history entries in the Claude API's beta memory stores, belong to the memory store. Because of that, they stay in place after the memory they describe is deleted. Every version is retained for at least the version retention period, counted from when it was written. The exception is deletion of the store itself, in which case that minimum retention does not apply.